A portfolio system that only runs reports supplies none of the figures that it might otherwise share with a custodian, so there is no book-of-record question to put to the advisor. The custodian provides both its shared and its custodian-only fields, just as it does with no portfolio platform connected, while the reports still cover what a custodian doesn't report. An advisor who picks the portfolio platform as book of record gets only the custodian-only fields from the custodian. These cases are laid out in `/pre-meeting`, part of Anthropic's Claude for Financial Advisors plugin.